A developer porting Messages API code to Apple's Foundation Models framework may look for a place to set stop sequences and find none. Apple's provider protocol, the interface through which a model plugs into the framework, cannot describe them. Because of that gap, stop sequences appear on the list of features unavailable through Claude for Foundation Models, the beta Swift package that lets `LanguageModelSession` send its requests to the Claude API.